**Requesting a fix from the page itself**

A reader who spots an outdated figure on a hosted page does not have to go back to Slack to report it. If Claude published the page from a Slack channel, or from a thread in a channel, it continues to watch that page for comments. The reader begins a comment on the part that needs changing and then either mentions `@claude` in it or sends it with **Send to Claude**. This comment route is part of Claude Tag and does not cover pages published in a direct message.